**Limits on `plugins[i].headers`**

`plugins[i].headers` holds the headers that an entry in Claude Code's `marketplace.json` supplies for an `archive` source. Request-routing headers and identity headers are off limits there. Claude Code removes such a header when it downloads the plugin, and `claude plugin validate` flags it as a Warning against `plugins[i].headers.<name>`:

```text
Header "x" is a request-routing/identity header that catalog entries may not set; Claude Code drops it at download time.
```